A bookkeeping firm runs a month-end reconciliation agent on Managed Agents. After the session has started, an accountant decides that all remaining summaries should group expenses by department. The developer's first idea is to rewrite the agent's `system` field while the session is live.

That route is closed: in Managed Agents, the agent's own `system` field cannot change during a session. The way to add an instruction partway through is to send a `system.message` event carrying it. The event applies to the turn in which it is sent and to all later turns, so the grouping rule does not need repeating on each turn.

This is the Managed Agents form of a mid-conversation system message. The Messages API handles the same need differently: there, the developer appends a message with `role` `"system"` to `messages` at the point where the instruction starts to apply.